When "Test setup" or a later check inspects a customer's Enterprise Frontier Safeguards (EFS) S3 bucket for Claude Platform, Anthropic has read access to how the bucket is configured. That covers the bucket policy, encryption, versioning, lifecycle, location, public access block, ownership controls, Object Lock, replication and inventory settings, among others. Tags are readable through `s3:GetBucketTagging` and Intelligent-Tiering settings through `s3:GetIntelligentTieringConfiguration`. Listing `inventory/` reports and running `kms:DescribeKey` on the bucket key are permitted too. All of these grants belong to the verify role, `VerifyRole` in the CloudFormation template.